While browsing a forum, a graduate student finds a URL that promises to let Claude read and organize his reference library. The poster is anonymous and has no visible tie to the company that makes the library app.

The URL points to a remote MCP server, which Claude reaches through a custom connector. MCP, the Model Context Protocol, is an open standard for connecting AI applications to tools and data. A remote MCP server acts as an intermediary between Claude and the external application, and custom connectors can link to services that Anthropic has not verified. Connecting grants Claude the ability to access and potentially modify data based on the student's permissions. He should connect Claude only to servers built and hosted by organizations and applications he trusts. Since he cannot tell who runs this one, he should leave it unconnected.